**Worked example: screenshot tokens in a long Claude Sonnet 4.6 session**

Suppose an agent loop sends the medium-effort request that Anthropic published on May 13, 2026 in "Best practices for computer and browser use with Claude":

```python
response = client.beta.messages.create(
    model="claude-sonnet-4-6",
    max_tokens=16000,
    betas=["computer-use-2025-11-24"],
    thinking={"type": "adaptive"},
    output_config={"effort": "medium"},
    messages=[...],
    tools=[
        {
            "type": "computer_20251124",
            "name": "computer",
            "display_width_px": 1280,
            "display_height_px": 720,
        }
    ],
)
```

The call pairs adaptive thinking with `medium` effort and declares a display of 1280 by 720 pixels. Every action the agent takes generates a new image, and Anthropic puts each one at roughly 1,000–1,800 tokens depending on resolution. At that rate, 20 screenshots take about 20,000–36,000 tokens and 50 take about 50,000–90,000. Those totals leave out the system prompt, tool definitions and text content. With those counted, Anthropic says a 200k context window can fill up in well under 100 screenshots.

Context management has two goals, according to Anthropic. Total tokens must stay bounded, and prompt caching must stay effective so that the same prefix is not paid for at full price repeatedly. Anthropic found that this work has more impact on the cost and latency of a long-running agent than almost any other optimization.

Three layers address the problem and compose cleanly:

1. Place cache breakpoints, the markers that should land on content that recurs across turns.
2. Prune old screenshots in a way that does not break the cache.
3. Summarize the history when pruning isn't enough.